**`claude daemon stop --any`**

`claude daemon stop --any` stops the Claude Code supervisor for background sessions, together with the sessions it hosts. The `--any` flag confirms that you are stopping an on-demand supervisor, which is the default kind. With `--keep-workers` added, background sessions stay running so that the next supervisor can reconnect to them. Use the command to recover from an unresponsive supervisor.

```bash
claude daemon stop --any --keep-workers
```